**Chat, Claude Code and Claude Cowork Compared**

The Claude Cowork product guide from Anthropic includes a "Claude product matrix" that shows when to use each of three surfaces. A surface is one of the products through which a person works with Claude.

| | Chat | Claude Code | Claude Cowork |
|---|---|---|---|
| Best for | Conversational drafting, research and analysis in a chat interface | Agentic coding inside a repo: building, refactoring, testing | Cross-app knowledge work that touches files and multiple tools |
| Primary users | Anyone | Developers | Knowledge workers (analysts, PMs, operators, researchers, marketers, lawyers) |
| Where it runs | Browser, desktop, mobile | Terminal, IDE | Claude desktop app |

Each surface has an example task in the matrix. For Chat, the request is "Summarize this report and draft a response." For Claude Code, it is "Refactor this module and run the tests." For Claude Cowork, it is "Read the five vendor PDFs in my Downloads folder, compare them on price and SLAs, and put the result in a spreadsheet."

The examples differ in what they touch. The Chat request concerns one report and a written reply. The Claude Code request concerns a module of code and the tests. The Cowork request starts from files in a folder, compares them on price and SLAs (service-level agreements), and ends in a spreadsheet.

Audience and location differ as well. Chat is the only one of the three that the matrix lists for anyone, and the only one it lists for mobile. Claude Code is placed in the terminal and the IDE, while Cowork is placed in the Claude desktop app.